**Q: My setup script drops whatever the user types into the settings file. Anything I should do to that text first?**

Sanitize it by escaping double quotes. The plugin-settings skill, from the plugin-dev plugin in anthropics/claude-plugins-official, lists this among its security considerations for Claude Code plugins that write a `.claude/plugin-name.local.md` settings file from user input. Its example uses `sed` to put a backslash before each `"`, then writes the result as a quoted value in the YAML frontmatter, the fields between the `---` markers:

```bash
# Escape quotes in user input
SAFE_VALUE=$(echo "$USER_INPUT" | sed 's/"/\\"/g')

# Write to file
cat > "$STATE_FILE" <<EOF
---
user_setting: "$SAFE_VALUE"
---
EOF
```

Here `$STATE_FILE` is the path of the settings file.